**Do I write my own pagination loop for batches?**

*Old habit from other APIs: I fetch a page, grab a cursor, fetch the next. Is that what I need to walk through my Claude API Message Batches in Ruby?*

You can skip the manual loop. The Claude Ruby SDK lets you chain `auto_paging_each` onto the list call and handle each batch in a block:

```ruby
client.messages.batches.list.auto_paging_each do |batch|
  puts "#{batch.id} #{batch.processing_status}"
end
```

A Message Batch is a set of requests submitted together through `client.messages.batches.create`, and `list` covers the batches themselves, not the replies inside them; those come from `results_streaming(batch.id)`. If you filter inside the block, remember that `processing_status` is a Symbol, so compare it with `:ended` and not `"ended"`.